**Two ways to set a meeting time through the Zoom REST API**

To schedule a Zoom meeting at a given moment, a request body can state the time in UTC or in a named time zone. The UTC option ends the timestamp with Z and omits any zone:

```json
{
  "topic": "Team Meeting",
  "type": 2,
  "start_time": "2025-03-15T17:00:00Z",
  "duration": 60
}
```

For the local option, the Z is dropped and a zone is added, as in `"start_time": "2025-03-15T10:00:00"` with `"timezone": "America/Los_Angeles"`. Both bodies also carry `topic`, `type` and `duration`. The fields that make the difference are `start_time` and `timezone`, as shown in the partner-built Zoom plugin's API Architecture guide.